**Q: Does business-pulse show money going out, or only money coming in?**

It covers outgoing money too, where the relevant tools are connected. The business-pulse skill in Anthropic's small-business plugin reads four spending sources:

- Ramp supplies the week's company card spend and the account balance, read-only.
- Gusto supplies the next payroll run date and amount, which the skill calls the week's biggest cash commitment.
- Expensify supplies last week's card spend and any expenses missing receipts, read-only, so spending surprises surface before the month-end scramble.
- TikTok Ads supplies last week's ad spend, results and cost per result, so paid spend appears next to the sales it claims to drive.